Noor administers Claude Code for her company and maintains a centrally managed script that shortens what tools return before Claude reads it. After an upgrade, one tool's calls bring back an error about the rewrite, and she wants the shortened version to go through.

Her script is a managed `PostToolUse` hook, and the altered output is a rewrite. Claude Code 2.1.334 changed how managed `PostToolUse` hooks behave here: when a tool can't use a rewrite, Claude gets an error that says so.

The fix is in what the hook returns. To keep the rewrite, a hook must return the tool's own output shape. Noor compares her hook's result with what that tool produces, then changes the hook so that the shortened content comes back in the same shape.